`cargo add anthropic` puts the Anthropic Rust SDK (beta) into a Rust project, and it is paired with a second command that adds the Tokio runtime. The SDK is an async library for the Claude API. Tokio is installed with two features turned on, `macros` and `rt-multi-thread`:

```bash
cargo add anthropic
cargo add tokio --features macros,rt-multi-thread
```

Minor SDK releases before version 1.0 can include breaking changes.